At a lending company, a risk operations manager watches applications pile up. Each one takes an analyst about half an hour to check for fraud, and she cannot hire fast enough to clear the backlog.

Inscribe builds AI Risk Agents for financial services and uses Claude to power them. Anthropic's guide "Building effective AI agents," in its spotlight on financial services, reports that the agents cut fraud review time by 20x, from 30 minutes to 90 seconds, while increasing output by 70x.

Both numbers come from client examples, so they describe what particular Inscribe clients saw. The manager's own half-hour reviews match the 30-minute starting point in those examples, which makes the 90-second figure a useful comparison as she weighs automated fraud detection and risk assessment for her queue.